An invalid key and a key without the needed permissions are different Claude API problems, and the Anthropic Python SDK reports them as `anthropic.AuthenticationError` and `anthropic.PermissionDeniedError`. A wrong model or endpoint raises `anthropic.NotFoundError`, and a bad request raises `anthropic.BadRequestError`, whose `e.message` explains the problem. Rate limiting surfaces as `anthropic.RateLimitError`, a network failure as `anthropic.APIConnectionError`, and a general API status error as `anthropic.APIStatusError`.

```python
try:
    response = client.messages.create(...)
except anthropic.AuthenticationError:
    print("Invalid API key")
except anthropic.PermissionDeniedError:
    print("API key lacks required permissions")
except anthropic.APIConnectionError:
    print("Network error. Check internet connection.")
```